**Where does the Claude button's CSS go? Our CSP blocks inline styles.**

For the Claude Platform OAuth (beta) sign-in and Linked billing buttons, Anthropic supplies the CSS as a `<style>` block, and its normal home is the `<head>` of your page. A Content Security Policy (CSP) that disallows inline styles changes only the location: copy the rules out of the block and into your site's own style sheet. For example, this rule would move over as it is:

```css
.claude-button:hover {
  background: var(--claude-button-fill-hover);
}
```

Move the rest the same way, including the `.claude-button`, `.claude-button-dark`, `.claude-button:focus-visible`, `.claude-button svg` and `.claude-button path` rules. The button's HTML depends on this CSS for its look.